A side-agent that runs for twenty minutes before its prompt is sent again will outlast the default 5-minute lifetime of a cached prefix on the Claude Messages API. To keep that prefix available for an hour, the request can ask for the extended cache, which carries an additional cost and is offered wherever prompt caching is supported. The request asks for it by adding a `ttl` key with the value `1h` to its `cache_control` object:

```json
"cache_control": {
  "type": "ephemeral",
  "ttl": "1h"
}
```